An engineer in Bangalore put a repeating Tuesday reminder in his own calendar for a standards call about delivering workflow instructions to AI agents. One week he joined at the usual hour and found the call already under way.

His fixed reminder assumed a time that is only a default. The weekly Working Session of the Skills Over MCP Working Group, which defines how agent skills (structured instructions for agent workflows) travel through the Model Context Protocol, starts by default at 9:00 AM Pacific. Sessions may occasionally be scheduled earlier to better accommodate non-US time zones. The 60-minute Tuesday meeting therefore usually begins at 9:00 AM Pacific, but not always. Before each session, he should check the published meeting at meet.modelcontextprotocol.io instead of relying on the recurring entry he made himself.